Three kinds of agent activity fall outside the sandbox policy in the claude-quickstarts self-hosted demo for Claude Managed Agents: `web_fetch`, `web_search`, and MCP servers, all of which execute on Anthropic's side. Inside the sandbox the picture differs. File and network access is refused unless `policy.yaml` permits it, enforcement happens outside the agent's own process, and network decisions are written to a log. The runtime doing this work is NVIDIA OpenShell, an Apache 2.0 open source runtime for agents.